Recording with Zoom's Windows Meeting SDK has two related global errors: a recording disclaimer that needs processing is 28, `SDKERR_NEED_USER_CONFIRM_RECORD_DISCLAIMER`, and no recording in progress is 9, `SDKERR_NORECORDINGINPROCESS`. On the media side, the Zoom plugin's table gives 10 (`SDKERR_TRANSCODER_NOFOUND`) for a missing transcoder module and 11 (`SDKERR_VIDEO_NOTREADY`) for a video service that is not ready. Finding no audio device yields 16, `SDKERR_NO_AUDIODEVICE_ISFOUND`; finding no video device yields 17, `SDKERR_NO_VIDEODEVICE_ISFOUND`. A computer that misses the minimum requirements for virtual background yields 27, `SDKERR_HARDWARE_NOT_MEET_FOR_VB`.